**Q: Does the Managed Agents TypeScript reference custom tool loop queue tool calls, and do I need my own retry wrapper around `sessions.events.send`?**

No on both counts. The reference loop for Claude Managed Agents (`@anthropic-ai/sdk` 1.19.0 or later) answers tool calls side by side, so a call awaiting approval doesn't hold up the others. It also retries failed sends, starting from this client setting:

```typescript
const sessions = client.withOptions({ maxRetries: 10 }).beta.sessions;
```

Its `send` helper then waits 10 seconds and tries again on statuses 408, 409, 429 and 500 or above. Not every failure is retried: 401 and 403 are thrown, and other refusals below 500, such as one for an archived session, are logged and dropped.